**The tier tables for the Claude API: floor, ceiling, or negotiable?**

Ceiling, with room to ask for more. The published figures are the standard limits for each usage tier, and they represent the maximum usage allowed. They aren't guaranteed minimums, so a listed number doesn't promise that you'll always get that much throughput.

Anthropic states two aims for them: reducing unintentional overspend, and distributing resources fairly among users. If your organization needs more than its tier's standard limits, it can request higher limits. Note too that new organizations, or ones with limited usage history, may start in the Evaluation tier with limits below the standard figures.